Amara writes release notes and relies on a colleague's MCP server to fetch ticket summaries in Claude Code. This morning the export tool seems to have vanished, and she has no wish to dig through configuration files.

Her quickest move is to ask Claude why the tool is missing. When Claude Code excludes an MCP tool because its input schema is invalid, it tells Claude which tools it excluded and why. Claude can pass that explanation on, for example that a top-level property name contains a disallowed character. The same reason is recorded in the server's log, where her colleague can read it.

The repair happens on the server. Once her colleague corrects the schema there, the tool comes back the next time Claude Code loads that server's tools.